The controller of a hotel group is responsible for signing off each property company's books when the month ends. She would like the whole package assembled for her review. She also wonders whether the same tool could handle the daily reconciling her clerks do.

In the Month End Closer plugin from the Claude marketplace, the component named `month-end-closer` answers the first need. It runs the month-end close for an entity, covering accruals, roll-forwards and variance commentary, and then stages the close package for controller sign-off. The approval therefore stays with her. The second need falls outside its purpose: `month-end-closer` is meant for period-end close and not for daily reconciliation, so it is the wrong choice for the clerks' daily work.